A physical therapist likes to keep up with published studies on knee rehabilitation. He uses Claude on his own account and wishes it could pull actual papers for him, so that he no longer has to search a separate website and paste the results in.

He needs the PubMed connector, which gives Claude direct access to PubMed, the U.S. National Library of Medicine's database of over 36 million biomedical citations. For an individual Claude user, setup takes three steps:

1. Navigate to Settings > Connectors.
2. Find "PubMed".
3. Click "Connect".

After connecting, he can ask Claude to find recent studies on his topic and summarize the new contributions. The connector is free for all Claude users. Adding it for a whole organization on a Team or Enterprise plan is a separate procedure, which an Owner carries out under Admin settings > Connectors.